`telemetry.forward_to` is the Claude apps gateway setting that lists where the gateway relays OpenTelemetry (OTLP) traffic from signed-in Claude Code clients. In the example AWS deployment, it points at an OpenTelemetry collector such as the AWS Distro for OpenTelemetry (ADOT) collector, run as a separate internal service reachable over `https://`. The collector then exports to Amazon CloudWatch, Amazon Managed Service for Prometheus, or any OTLP backend. Set it together with `listen.public_url`. Each destination gets metrics only by default, so logs and traces need extra configuration.